An erasure request doesn't always mean that the end customer is leaving. To erase the details you stored about a continuing customer on Claude Platform, the old record is deleted last: a fresh one is created first, and the customer's requests are moved to its ID. These records are user profiles, and the final step uses `DELETE /v1/user_profiles/{id}`. Developers who offer the customer zero data retention (ZDR) should start by checking the separate rules that cover replacing a user profile.